**Q: My machine doesn't have `python3` on the path. At the very end of `/code-modernization:modernize-verify`, the report refresh is optional, right?**

Yes. The verify command of the Code Modernization plugin for Claude Code finishes by telling Claude to refresh the report and then name the next step. The refresh is this call, where `$system` is the name of the system being verified:

```
python3 "${CLAUDE_PLUGIN_ROOT}/scripts/build_report.py" $system
```

The command treats that report as a convenience. If the script fails or `python3` is missing, Claude says so in one line and carries on to the next step. That leniency covers the report only: the verdict itself is computed earlier by another Python script, `proof_pack.py`, which writes `analysis/$system/VERIFICATION.md`.